Contractors at a mobile-game localization shop are blocked from one portion of the agents' stored memory, the part about an unannounced title. An in-house permission service makes that call. The shop is about to go back to release 0.18.0, where the block would have nothing to act on.

Self-hosted Claude Managed Agents 0.18.0 and earlier ask an operator's own authorization service only about a whole resource, such as a memory store. They never ask about its parts, so a rule that denies only a part is never consulted.

Before rolling back to one of these releases, find each rule that denies part of a resource and change it to deny the whole resource. For the shop, that means denying contractors the entire memory store. The change is made in the authorization rules, outside the old release's configuration files.